# Code review: a release script built on `claude plugin validate --json`

The script under review saves Claude Code's plugin validation report and treats success as readiness for Anthropic's directory:

```bash
claude plugin validate ./my-plugin --json > report.json
if [ $? -eq 0 ]; then
  echo "ready to submit"
else
  cat report.json
fi
```

**Comment 1: exit `0` says nothing about directory readiness here.** The validator reports findings, such as a missing README, from a subset of the checks that Anthropic's directory runs on a submitted plugin. Text output lists them in the section starting `Plugin directory checks for`. They alter the verdict and exit code only with `--profile directory`, which the script omits.

**Comment 2: the `else` branch can print an empty file.** Exit `2` means that the validator itself failed, for example on an unreadable path, with `Unexpected error during validation: <reason>`. With `--json`, nothing reaches stdout in that case and the message goes to stderr.

**Comment 3: whatever reads `report.json` must accept `null`.** The `directory` field (v2.1.305 or later) holds the directory check results, and is `null` when there was no plugin to check and `--profile directory` wasn't passed. `provides` (v2.1.326 or later) gives the plugin's components by kind, or `null` when the run can't list them.

**Comment 4: surface `advice`.** From v2.1.295, each entry has `file`, `message` and `installLine`: the README, the advice and the line to paste.

Revised version, for v2.1.305 or later:

```bash
claude plugin validate ./my-plugin --profile directory --json > report.json
case $? in
  0) echo "local checks passed" ;;
  1) cat report.json ;;
  2) echo "validator failed; see stderr" ;;
esac
```